Claude Code's Fable usage-credits consent prompt asks whether to continue on a Fable model using usage credits, and how long the answer lasts depends on where you give it. When you're signed in with `/login` and continue on Fable at the terminal or in VS Code, Claude Code saves that choice for later sessions. With Remote Control connected in an interactive terminal session, you can also answer the mid-session prompt on your device. That answer lasts for that session only, and answering on the device requires Claude Code v2.1.323 or later.